Batch mode in Zoom AI Services Scribe runs transcription as asynchronous jobs. The `scribe` skill in the Zoom plugin for Claude lists five endpoints for it:

| Method | Path | Use |
|---|---|---|
| `POST` | `/aiservices/scribe/jobs` | Submit an asynchronous batch job |
| `GET` | `/aiservices/scribe/jobs` | List jobs |
| `GET` | `/aiservices/scribe/jobs/{jobId}` | Inspect job summary/state |
| `DELETE` | `/aiservices/scribe/jobs/{jobId}` | Cancel a queued or processing job |
| `GET` | `/aiservices/scribe/jobs/{jobId}/files` | Inspect per-file results |